The `!` prefix in Claude Code marks a command that the developer types, and in most sessions a command entered after it runs unsandboxed. For an organization that requires Bash sandboxing through managed settings, this means typed commands can fall outside the policy's limits. Bash sandboxing is the feature in which the operating system restricts where Claude's shell commands can write and which websites and servers they can reach.